Tom coaches a sales team and keeps a phone reminder that says "catch up on Slack" every Monday. He would rather have the summary waiting, but he doesn't want to fill in a form.

He can create a scheduled task, the Claude Cowork feature for recurring work, from any Claude conversation. He describes the task and how often it should run:

> Every Monday at 9 AM, summarize last week's messages in my team's Slack channels.

Claude may ask about the details first. If Tom is asked to confirm, he reviews the task name, schedule, and instructions, then selects **Schedule**. A new summary arrives each Monday.

The path differs in the legacy interface, where the message box shows **Chat** and **Cowork**. There, Tom selects **Scheduled** in the left sidebar and then **New task > Create with Claude**.